The groundcover plugin for Claude, found in the plugin marketplace on claude.com, includes three items. One is a connector, also named groundcover, which connects to `mcp.groundcover.com`. The other two are components named `discovery` and `gcql-advanced`. The `discovery` component looks at groundcover fields, values, entities, metrics, and signal shape before a query is written, while `gcql-advanced` composes non-simple gcQL for groundcover's read-only public query tools.